**Business teams building their own tools with IT in control**

Operations, finance and go-to-market teams can make their own tools while IT keeps control: this is the use described in one partner listing on the Claude Marketplace. Building is not limited to those teams, because the listing says anyone at the company can build, ship and run internal apps, workflows and AI agents. The product is Major, which the listing calls a governed platform.